**Naming rules for `outputs` in a Claude Approvals classifier**

The `outputs` map in a custom classifier's `def.yml` holds the names and values of the answers that the model can pick. Claude Approvals, in public beta on Team and Enterprise plans, expects both names and values in lower-case letters, digits, and `_`. The name `severity` is not allowed for an output. Five words can't serve as values: `true`, `false`, `error`, `incomplete`, and `complete`. The values `"yes"` and `"no"` are allowed, but they need quotes around them.

```yaml
outputs:
  breaking: { type: criteria, values: ["yes", "no"] }
```